A reporting analyst at an internet provider is building a dashboard that shows every outcome label configured in Zoom Contact Center, along with the groups those labels belong to. He has permission to read a single label and asks whether he can pull the full lists with it.

The API calls these dispositions and disposition sets. In the Zoom plugin's granular scopes reference, part of Anthropic's knowledge-work-plugins GitHub repository, dispositions use the `disposition` resource and sets use `disposition_set`. Each has read (get), write (create), update and delete OAuth scopes, the permission strings endpoints require, such as `contact_center:read:disposition:admin`.

Listing is handled separately, with two scopes of its own:

```
contact_center:read:list_dispositions:admin
contact_center:read:list_disposition_sets:admin
```

His dashboard needs both list scopes, because the single-item read scopes are mapped only to the get endpoints.